A developer of a tutoring app is building an internal viewer for conversation records and review documents stored in a school's bucket. She needs to know how long each kind of file stays before her links break.

For an Enterprise Frontier Safeguards (EFS) customer-held Amazon S3 bucket on Claude Platform, two Terraform variables drive this. Objects under `transcripts/` and `review-summaries/` expire after `transcripts_expiry_days` (default 28), and their noncurrent versions, the copies left after expiry, go 3 days later.

A further rule, `anthropic-efs-review-expiry`, matches every key that starts with `review-`. It applies `review_expiry_days` (default 2555) to current and noncurrent versions alike:

```hcl
filter {
  prefix = "review-"
}
expiration {
  days = var.review_expiry_days
}
noncurrent_version_expiration {
  noncurrent_days = var.review_expiry_days
}
```

Summaries match both rules, so a summary expires after whichever number is shorter, and its noncurrent version lasts at most 3 days.